Oskar runs IT for an engineering firm that already sends its AI traffic through one internal proxy with its own logs. He would like Claude in Word and Excel to follow that route too.

Connecting the Claude Office add-ins through a third-party platform does this. Over an LLM gateway, Amazon Bedrock, Google Cloud Vertex AI or Microsoft Foundry, the add-ins send inference requests to the organization's infrastructure, and Oskar's team controls how that traffic is routed and logged. With a Claude account sign-in, the add-ins connect directly to Anthropic, unless the user signs in to an organization that manages them from the Enterprise Admin Console.

Oskar should compare features first, since some work differently through third-party platforms and others, such as dictation, are unavailable. Those same differences apply to members of an organization that manages the add-in from the Enterprise Admin Console.